Paying more for each cache write and still spending less per task sounds contradictory, but Anthropic measured that result with Claude Opus 5.6. On tasks with long commands, where a prompt cache on the 5-minute default can expire before the command finishes, cost fell by about 20–25 percent. The setting responsible was the 1-hour cache duration. Since its writes are the more expensive kind, it is worth choosing when commands outlast the default, and the duration should be selected with the workload in mind.